**Layers of Trust in Clinical AI: Epic's Account**

When Anthropic's Jonathan Dahlberg asked how trust in AI is built in a clinical setting, Seth Hain, SVP of R&D at the healthcare technology company Epic, answered that there are multiple layers.

The first is understanding. Clinicians and health systems, Hain said, need to trust that the vendor truly understands their needs. Epic has long required its developers to do "immersion", meaning time spent on-site and in person, at the elbow of clinicians and staff. There they learn workflows step by step, including where the software fits and where human interactions take place.

Code quality follows. Hain said Epic takes "do no harm" seriously because it works in healthcare, and that this starts with its own development pipelines. The work includes improving the quality of code as it goes out the door and using new capabilities, such as skills and MCP servers, to carry out additional checks the company could not do before.

Next comes oversight. Organizations need to be able to evaluate AI before taking it into production and to monitor it on an ongoing basis. Hain gave two examples. An early Epic capability summarized the medical record and linked to the parts of the record where clinicians could verify it, which he said gave organizations and users confidence ahead of more agentic capabilities. Another capability drafts replies so physicians and nurses can respond quickly to patient messages. In Hain's judgment, someone who uses those drafts unedited a hundred percent of the time is using it incorrectly, and so is someone who uses them zero percent of the time.

Finally, the user experience has to keep adapting. Hain said today's AI should help acclimate people across healthcare to what is coming, and that a number of people at Epic spend a lot of time on how product design evolves as models and agentic capabilities improve.